A bicycle wholesaler's developer is debugging a run in which Claude filled in a desktop stock program incorrectly, and she goes looking for an Anthropic-side archive of the screen captures.

Her own machines are the place to look. The computer use tool, which gives Claude screenshot, mouse and keyboard control, is a client-side tool: screenshots and files are captured and stored in the developer's environment, not by Anthropic. Anthropic processes the screenshot images and action requests in real time as part of the API call, and its API data retention terms govern those requests.

Because the application controls storage, computer use is eligible for zero data retention (ZDR), with restrictions applying to Covered Models. It is also eligible for HIPAA readiness. Both apply to `/v1/messages` requests that use the `computer` toolset or tool. For debugging, her application should save the screenshots it takes at each step.